Months ago, Helen bought Claude for her running partner, intending to hand it over at their post-marathon dinner tucked inside a handwritten card. The dinner is finally coming up, and she wonders whether writing it in a card is allowed or whether it has to be sent some official way.

Helen bought a Claude gift subscription with the shareable link option, one of two delivery options for gifts purchased while they were still available. With this option, the purchaser received a link that they could share however they liked: in a card, in a text message, or in person. Her card is a fine way to pass it on. She should check the calendar first, because previously purchased gifts expire 365 days after the purchase date.